A delegated task in Claude Managed Agents multiagent sessions (beta) is the message a coordinator agent gives a subagent, and it has to stand alone. It needs the paths to work on, the constraints to respect and the format for the report. The reason is visibility: the coordinator's conversation is hidden from subagents. All agents in the session share the container's filesystem, so a path written into the task lets the subagent find the files.